A sales rep researching a person in Common Room may also want to know where that person's company stands and how to open a conversation. The last two parts of the profile answer this: one or two sentences on the company's status, then two or three specific, signal-backed openers. The contact-research skill, found in the Common Room plugin in anthropics/knowledge-work-plugins, labels them Account Context and Conversation Starters, in that order.